**`base_path` and `until_done()` in Python memory code**

`BetaLocalFilesystemMemoryTool(base_path="./memory")` builds a disk-backed implementation of the Claude API memory tool in the Python SDK. Import it from `anthropic.tools` and pass the object in `tools` to `client.beta.messages.tool_runner`, the helper that runs the tool-use loop. `runner.until_done()` then gives back the final message. The runner is in the beta namespace, though the memory tool requires no beta header.

```python
import anthropic
from anthropic.tools import BetaLocalFilesystemMemoryTool

client = anthropic.Anthropic()
memory = BetaLocalFilesystemMemoryTool(base_path="./memory")

runner = client.beta.messages.tool_runner(
    model="claude-opus-5-6",
    max_tokens=1024,
    messages=[{"role": "user", "content": "Remember that customer Acme Corp prefers email follow-ups."}],
    tools=[memory],
)

final_message = runner.until_done()
print(final_message.content)
```